Kenji runs the website of a family pottery studio and thinks one of Anthropic's web robots is ignoring the rules he set for crawlers. He begins drafting a complaint from the free personal mailbox he uses for everything.

Anthropic accepts email from site owners who have questions about its bots (ClaudeBot, Claude-User and Claude-SearchBot) or who believe they may be malfunctioning. The contact address appears in the Claude Help Center article titled "Does Anthropic crawl data from the web, and how can site owners block the crawler?"

The sender address matters. Anthropic asks people to write from an email address that includes the domain they are reporting on, since reports are otherwise difficult to verify. Kenji should discard the personal draft and send his message from a mailbox at the studio's own domain.